**My handler filters `server_tool_use` blocks on `name == "code_execution"` and never matches the commands Claude runs. What name should I look for?**

Match the sub-tool names. Adding one `code_execution` entry to a Claude API request automatically gives Claude two sub-tools, and a `server_tool_use` block (the record of a command Claude ran) carries the sub-tool's name:

- `bash_code_execution` runs shell commands.
- `text_editor_code_execution` views, creates, and edits files, which includes writing code.

You don't declare either one yourself. A shell call looks like this in the response:

```json
{
  "type": "server_tool_use",
  "id": "srvtoolu_01B3C4D5E6F7G8H9I0J1K2L3",
  "name": "bash_code_execution",
  "input": {"command": "ls -la | head -5"}
}
```